To check whether an implementation matches its written design, an agent needs the prose and the program together. Claude Managed Agents (beta) allows both to be mounted in a session's sandbox. Design notes saved as `.md` or `.txt` fall under documents. The program, whether it is in `.rs`, `.go`, `.ts`, `.js`, `.py` or another extension, falls under source code. These categories are part of the feature's supported file types, which extend to any file type.